A volunteer coordinator at a food bank wants colleagues to type ordinary sentences into the group's Zoom chat and have a bot understand them. She asks her developer whether a language model could sit between the chat and the rest of Zoom.

The partner-built Zoom plugin for Claude, kept in the GitHub repository anthropics/knowledge-work-plugins, covers this case. Its team-chat skill includes an example called LLM Integration, at `partner-built/zoom-plugin/skills/team-chat/examples/llm-integration.md`. The approach is to use a large language model (LLM) to interpret the user's intent from Zoom Team Chat messages. Once the intent is known, the integration either calls Zoom APIs or responds with rich message cards.

For the developer, this splits the work in two. The LLM works out what the volunteer meant, and the integration then makes the Zoom API call or posts a card in reply.